# Troubleshooting: Update Work Item fails

**Applies to:** the beta Claude API endpoint `POST /v1/environments/{environment_id}/work/{work_id}`, which updates the metadata of a work item (a unit of work in a self-hosted environment).

**Where the error code is.** Look in `error.details.error_code` of the response body. Three codes are listed for this endpoint, and each comes with HTTP status 400:

| Code | HTTP status |
|---|---|
| `claude_code_key_creator_not_member` | 400 |
| `invalid_metadata` | 400 |
| `organization_on_hold` | 400 |

Because the status is the same for all three, the code is what tells them apart. The endpoint can return the general HTTP errors as well, like any other method.

**Symptom: `invalid_metadata`.** The `metadata` that was sent has too many keys, contains a key or value that is too long, or uses a reserved key. Read the error message before changing anything, since it names each problem.

**Symptom: the credential is refused.** Check which credential the request carries. Update Work Item takes a Claude API key, while the environment key and the work item's `secret` are both rejected. Callers on Claude Platform on AWS or on Claude Models on Google Cloud (Anthropic managed) authenticate with the credentials of that platform in place of a Claude API key.

**Symptom: an old key is still there after an update.** The request body is a patch that is merged, so sending new keys is not a way to clear old ones. Deletion needs the key set to null, as in `{"metadata": {"foo": null}}`. A string value upserts the key, and a body with no `metadata` field keeps the existing metadata as it was.